**We write all our media queries by hand, and the stylesheet keeps growing. What are we gaining from that, and what does it cost us?**

The gain is precise control over how the layout behaves at specific viewport widths. The cost, as Anthropic's article "Build responsive web layouts" describes it, is maintenance: manual CSS media queries mean keeping duplicate or overridden styles, and these become difficult to track across large stylesheets. The article's sample shows the pattern on a small scale, with `padding` set once in the base styles and again at a breakpoint:

```css
.container {
  width: 100%;
  padding: 1rem;
}

@media (min-width: 768px) {
  .container {
    padding: 2rem;
  }
}
```

The same selector now appears in two places, with the second value overriding the first from 768px upward.